**Q: My Node app uses the TypeScript Agent SDK, but I'd like Claude Code itself to run inside a container or on a remote box. Is there a way to control how it gets launched?**

There is. The `spawnClaudeCodeProcess` option lets you provide a custom function that spawns the Claude Code process, and it is the way to run Claude Code in VMs, containers, or remote environments. The function has the type `(options: SpawnOptions) => SpawnedProcess`: it receives the spawn options and returns the spawned process.

```typescript
import { query } from "@anthropic-ai/claude-agent-sdk";

const result = query({
  prompt: "Analyze this code",
  options: {
    spawnClaudeCodeProcess: spawnInContainer, // your own function
  },
});
```

The option defaults to `undefined`, so no custom spawn function is in effect until you set one.